**So my little SDK wrapper hands apps a slimmed-down reply: the text, the tool calls, and that's about it. A user says that isn't enough for Claude's newer thinking models. What am I leaving out?**

For Claude models with preserved thinking, such as Claude Opus 5.5, a library, proxy or gateway should return two things that slimming tends to discard. The first is any thinking block whose text is empty. Such a block is complete, because its `signature` carries the reasoning in encrypted form, and the caller has to send each response's whole `content` array back, in order, empty-text thinking blocks included. The second is the `input_transformations` array. Pass both up to the app that made the Claude API call.